Getting an HTTP response object back from a low-level call like `client.get` or `client.post` involves one renamed class in `anthropic` Python SDK 1.x. The SDK's HTTP layer moved from `httpx` to the fork `httpx2`, and the response object is now an `httpx2` type exposing the same attributes as before. Annotations and `isinstance` checks on the returned value should name the new class as well. The 0.x form `cast_to=httpx.Response` therefore becomes `cast_to=httpx2.Response`.

```python
import httpx2

response: httpx2.Response = client.get(..., cast_to=httpx2.Response)
```